Prerequisites for a first API call to Claude Models on Google Cloud (Anthropic managed) fall into three groups. The Google Cloud project needs an active subscription and an Anthropic organization whose setup is complete. The identity that makes the calls needs Application Default Credentials and the `roles/claude.user` IAM role, granted on the project. The caller has to know the project ID and the workspace ID. Local development also requires the gcloud CLI.